**Requests that you must pay for: billable code execution**

Most of the point of Claude Platform linked billing (beta) is having a customer's Claude organization pay, but some Claude API requests have to be billed to you and sent as your operator service account, the service account that operates your OAuth app. Charging one of these to a customer fails with 400 `invalid_request_error`, without an error code. The requests in question are those that use billable code execution features.